Any caller that can reach the hosted research agent in the Claude Cookbook recipe "Hosting your agent" is trusted, provided the `session_id` it sends is well formed. Format validation is not authentication, and the design intends it that way: verifying callers is the gateway's job rather than the agent's. The placement of that gateway appears in the Kubernetes tier, tier 3. The component that trusts its callers is `hosting/server.py`, the FastAPI app wrapping the Python Claude Agent SDK agent.